# Troubleshooting: an organization's design system is missing in Claude Desktop on 3P

**Symptom.** You packaged a design system (brand and style templates for Design and Slides) as a plugin in a plugin marketplace and listed it as `plugin@marketplace`, but it doesn't appear for users of Claude Desktop on third-party (3P).

**Where to look.** Open `main.log` in the app's logs folder on an affected computer. Search for the plugin's name, then check whether `unpinned`, `external` or `unverified` appears with it. Each word has its own fix.

**`unpinned`.** The fix depends on where the marketplace lives. For a Git marketplace, put the full commit in `ref`; it must be the 40-character commit, not a branch or tag. For a marketplace served from a web server, set `manifestSha256`.

**`external`.** Move the plugin so that it sits inside the marketplace's own repository.

**`unverified`.** Edit marketplace.json and add the `sha256` of the plugin's archive.

**Nothing in the log mentions the plugin.** Work through three checks:

1. The `plugin@marketplace` entry is spelled correctly. Both names come from marketplace.json, as in `acme-design-system@acme-brands`.
2. The computer is able to fetch the repository.
3. Artifacts is turned on, along with Design, Slides, or both.

**After changing the list.** When you edit the list of design systems, users see the new list once they restart Claude Desktop.